**Open-source bugs as exam questions**

An engineer building an automated bug-fixer for a bookkeeping app distrusts coding benchmarks: if the tasks are public, a model could repeat a fix it met in training.

Anthropic's "Optimizing for cost and intelligence" page takes up that worry with a check for recall on SWE-bench Pro. The benchmark comes from Scale AI's 2025 paper "SWE-Bench Pro: Can AI Agents Solve Long-Horizon Software Engineering Tasks?". Recall here means reproducing parts of a task from training. A model judge found strong signs of it on some problems, and Anthropic recounted several cost and score comparisons on the subset without those problems.

Read that check when weighing the page's coding numbers. Its scores come from a 482-problem subset and are not comparable to the public leaderboard, so finish by trying the candidate Claude models on the bookkeeping app's own bugs.